**Why a member's group spend limit isn't the one being applied**

Suppose a member of a Claude Enterprise organization on usage-based billing has a personal spend limit and also belongs to a group with its own limit. The personal one wins whether it is larger or smaller than the group's. Neither of them lifts spending past the limit set for the whole organization, which stays a hard ceiling. These are the precedence rules for spend limits: individual over group, with the org-wide limit capping everything.